A scheduled deployment (an agent run at set times) on a self-hosted Claude Managed Agents server is created the same way as on the hosted service, once your client points at your server. Two restrictions apply to the self-hosted version: initial events can only be user messages, and resources can only be memory stores. As a result, a repository or an uploaded file can't be used by the scheduled deployment.